**Steering how a dream organizes memories**

A user who wants a say in how a Claude Managed Agents dream arranges its distilled memories can give it a steering prompt. Anthropic's "Agents that remember" workshop, from Code with Claude 2026, supplies this one: "I am attending CwC, and I want to remember what I've learned." A dream here means a run of Dreaming, which turns session transcripts and an existing memory store into a new store. When the dream is created in the Console, the prompt is entered after switching on the toggle labeled **Use custom instructions**.